A developer at a bicycle rental company has a Python class that talks to Claude through the Anthropic SDK, but can only try it by editing scripts. She wants a chat window to test it like a customer would. Later, the company's main site, which is not written in Python, may host the assistant.

Anthropic's customer support chatbot guide uses Streamlit for the test interface. A `main()` function in `app.py` sets up the chat page, and this command starts it:

```bash
streamlit run app.py
```

Because Streamlit is a Python framework, the guide gives this interface in Python only. The portable piece is the `ChatBot` class in `chatbot.py`, which wraps the SDK calls with one method that generates a message and another that processes user input. She can test with Streamlit now and rewrite `ChatBot` in another language afterward.